Claude for iOS limits its data access to what each specific request needs. It uses the device's current location only when location is relevant to what was asked, and members of Team or Enterprise plans can't use the location tool at this time. From the calendar, Claude accesses event details so that it can check availability and create or modify events, although editing an event depends on whether the user owns it. From Reminders, it accesses existing lists and items in order to add or manage tasks.